The build scripts that a robotics lab's agent must run only work on the lab's own workstations. A researcher tries `ant beta:worker` against Claude Models on Google Cloud (Anthropic managed), then the SDK worker helpers, and gets nowhere with either.

Self-hosted sandboxes are the right feature and are in beta on this platform, but neither `ant beta:worker` nor the SDK worker helpers are supported here. The lab writes its own worker, the program on its machines that serves the sandbox, against the Environments Work endpoints.

Two more differences shape the design. The worker authenticates with Google Cloud credentials, so there is no environment key in its configuration. Its sessions also can't use memory stores, which means that any plan for the agent to keep notes in a memory store doesn't work with this setup.